**Q: If I set Auto mode to Allowed in Claude for Government, it's just an extra choice in the menu and nobody's default changes. Correct?**

Not quite. On recent versions, allowing it also changes the starting mode. Once an administrator sets **Auto mode** to **Allowed** on the Config page, these sessions start in Auto mode:

- New Code sessions in Claude Desktop 2.9939.2 or later.
- New interactive sessions in the Claude Code command-line tool 2.1.283 or later.

Two conditions apply. The session has to use a model that supports Auto mode, and the default gives way when another mode is chosen. The same setting also makes Claude Desktop offer the mode in Cowork, where it appears as **Automatically approve**.